A choir director plans a whole concert year with a Claude assistant, pasting in long program notes. One evening the app loops: the server can't find the conversation, the app resends it, and the next turn fails the same way.

The app uses message threads, a beta feature of the Claude Messages API (header `message-threads-2026-08-12`), and half of its recovery is right. After a 404 with the error code `thread_not_found`, the remedy is a replay: send the full conversation from the app's own copy, with `system` and `tools`, in a new request, then continue from that response's `id`.

```json
"thread": {"type": "create"}
```

The missing half is an exit. If the continue request right after a replay returns `thread_not_found` again, the API may be unable to store that conversation, a very large one for example. The app then sends it without `thread`.